Claude for PowerPoint, the add-in that lets Claude work inside a deck, reads existing presentations in addition to building new ones. It can go through an entire presentation and summarize the argument that the deck is making, slide by slide. Reviewing a deck before a meeting is one situation where this reading ability applies.